**Pre-resizing images for Claude coordinates**

Pre-resizing means scaling an image in your own code, before uploading it to the Claude API, to the exact size Claude would resize it to. It is the most reliable approach for getting usable pixel coordinates. Claude reports positions in the image it processes, and after pre-resizing that image is the same one you hold. Bounding boxes and click points can therefore be applied to your copy with no conversion step.